A team whose OpenAI SDK script is being rate limited while calling Claude might look for limits listed under Chat Completions, since that is the path the script uses. The figures to consult are filed under a different endpoint. Traffic through Anthropic's OpenAI SDK compatibility layer is held to the standard limits that Anthropic sets for `/v1/messages` on the Claude API.